An IT architect is mapping every way his company has installed an AI assistant in Office over two years. Some staff got it from the store, some received a version that IT loaded directly, and a pilot group uses a version pointed at the company's own cloud. He has drawn a separate data box for each one.

For Claude for M365, one box per device is the correct picture. The per-app store listings, an enterprise sideload, and a custom manifest that points the add-in at your own cloud are all served from `https://pivot.claude.ai`. Browser storage is keyed to that address, so all of these installs read and write the same store on a given device.

The sharing stops at the device. Nothing syncs between devices or browsers, except a skill that a user saves to their Claude account.